**We poll memories on Bedrock to see whether they changed. I figured the only way is to download the full text each time and diff it. Is there something lighter?**

You don't need the text. A `BetaManagedAgentsMemory` object, the Claude API's representation of a text document in a memory store, always has `content_size_bytes` and `content_sha256` set. Only `content` depends on the view: it is `null` when the response uses `view=basic`. On Amazon Bedrock, request the basic view and compare those two fields with the values you saved earlier:

```
GET /anthropic/v1/memory_stores/{memory_store_id}/memories/{memory_id}?view=basic
```

Set `view=basic` explicitly here, because retrieve operations default to `full`. When the values differ from your saved ones, call the endpoint again without `view` to read the new content.